**Q: Minimum arguments for `anthropic_federation_rule`?**

Five are required in the Anthropic Terraform provider (public beta): `issuer_id` (the federation issuer's tagged ID), `match` (conditions on the verified JWT), `name` (a slug), `oauth_scope` (space-separated OAuth scopes) and `target` (the identity that minted tokens act as).

Five more are listed as optional: `applies_to_all_workspaces`, `deletion_protection`, `description` (free text), `token_lifetime_seconds` and `workspace_id`. One of those has a condition attached: `workspace_id` is required unless `applies_to_all_workspaces` is `true`. A working configuration therefore has the five required arguments plus either a `workspace_id` or `applies_to_all_workspaces = true`.